Items 17, 57, 97, 137 and onward are what an illustrative SOX audit sample looks like when 25 items are drawn from a population of 1,000. Dividing population size by sample size yields an interval of 40, item 17 is a random start inside the first interval, and every 40th item after it is taken. This worked example accompanies the systematic selection method in the audit-support skill of the finance plugin, published in Anthropic's knowledge-work-plugins repository.